Mei is porting an internal scheduling service to Go, where checking types costs little. She asks why she should wait until every file is translated before finding out what is broken.

She shouldn't, according to the Claude Code Migration Kit. Its normal order translates everything in Step 3 without the compiler and then grades everything in Step 4 with one batched survey build. When the target language's typecheck is cheap, and the kit names TypeScript and Go as examples, Step 4 dissolves into Step 3. Mei would run the typechecker inside every unit's loop instead of batching it.

The kit states the rule behind this as "every referee has a price, and the price decides its position in the loop," a referee being a check that grades the work. Dissolving requires removing the typecheck denies from an already installed `.claude/settings.json`.